**Prompt-based hooks**

Prompt-based hooks are one of two Claude Code hook types described in the plugin-dev hook-development skill, the other being command hooks, and they are the type the skill recommends. They use LLM-driven decision making for context-aware validation. The skill shows this form:

```json
{
  "type": "prompt",
  "prompt": "Evaluate if this tool use is appropriate: $TOOL_INPUT",
  "timeout": 30
}
```

The supported events the skill lists for them are Stop, SubagentStop, UserPromptSubmit and PreToolUse.